**An unfamiliar HTTP package appears after upgrading `anthropic` to 1.x**

A pull request that moves a project to the `anthropic` Python SDK 1.x can draw a warning from a reviewer or a supply-chain scanner about a dependency that looks like a lookalike of `httpx`. One line of provenance in the upgrade report answers the concern: the package is the SDK's own HTTP dependency, a fork that continues maintenance of `httpx`, written by that library's original author and published by Pydantic on version line 2.x. The package in question is `httpx2`, and its code lives at `github.com/pydantic/httpx2`.